**Design note: how shared Claude chats are kept out of search, and where that stops**

Claude users on Free, Pro, Max, and Ultra plans can share a chat snapshot through a public link. Three measures make those pages hard to discover without being handed the link.

1. **noindex.** Every shared chat page carries this instruction, the standard way of telling Google and other search engines not to display a page in results.
2. **No listing.** Anthropic publishes neither a directory nor a sitemap of shared chats.
3. **Unguessable addresses.** Each link is a long random string that cannot be guessed.

These measures have limits. Major search engines respect noindex, yet Anthropic cannot promise the same of every crawler online. An unguessable link also offers no protection once it is published: when the sharer or a recipient posts it on a forum, social feed, blog, or other public site, anyone who comes across it there can open the chat.

If a chat does surface in results, recovery happens in two stages. The user controls the first: setting the chat to Private in the Share menu, or switching it off in Settings > Privacy > Shared chats, ends access at once, so a click on the result no longer reveals the conversation. The second belongs to the search engines, which drop dead and noindexed pages on their own recrawl schedule, and this can take a while. For Google, the Remove outdated content tool accelerates removal. A copy saved by a third-party site requires contacting that site directly.